**Some of our developers live in the terminal, others in an IDE, and we also want unattended jobs. Do we need three different AI coding tools?**

Anthropic's Code Modernization Playbook treats this mix as normal and lists flexible deployment among the capabilities to assess in an agentic coding solution. Its reasoning is that enterprise development teams require flexibility in how they deploy such tools. It says tools must operate effectively in terminals, integrate with IDEs (integrated development environments), or run as headless CLI tools, meaning command-line programs run without an interactive interface, for automation scenarios. Those three modes match the three situations you describe, so they are worth checking for in each candidate you evaluate for modernization work.